A wildlife photographer needs to get from an inland town to a small island, and he suspects that no single kind of transport covers the whole way. He is tired of checking one site for trains, another for boats and a third for planes.

The Rome2Rio plugin in the Claude marketplace addresses this scattering. According to its listing, a user can ask for any trip, "from local routes to global journeys", and instantly see ways to get there in one place. The listed modes are train, bus, ferry, car and flight, and combinations of them are included, which matters when a journey needs a train and then a ferry. The listing adds that a map makes it easy to view and compare the options. The photographer would add Rome2Rio to Claude and ask for the trip between his town and the island.